**Decision guide: interpreting an unusual Quality Register row**

This guide covers the claude-for-manufacturing plugin (repository anthropics/claude-plugins-official), whose Quality Register page is rebuilt from rows that the skills `ncr-writeup` and `root-cause-capa` write, one row per NCR. The answers come from the plugin's quality register record contract.

**Is `status` set to `blocked`?** The NCR has no locatable requirement, so `requirement_cited` is null. Expect to find the row among the open items, carrying a *blocked* pill and the reason "no locatable requirement".

**Is `escape_clock_unknown` true?** Parts reached a customer, but no contractual window could be computed, so `escape_clock` (the NCR's `notification_deadline`) is null. The missing timestamp does not push the row down the page. It is sorted at the top with the escape clocks and reads *window unknown*.

**Is `previous_fix_held` null?** Do not treat it as `true`. The contract's sample data for `NCR-2026-0141`, shown after `ncr-writeup` and then `root-cause-capa` ran, demonstrates one case:

```yaml
recurrence: first_occurrence
prior_ncr_refs: []
previous_fix_held: null
```

No prior record existed for that NCR, so there was no fix to have held, and null is the value that expresses this.

**Is `contract_version` older than the current one?** The contract is at version 1, and each row records its version as a required integer. For a row with an older version, the page reads whichever fields it knows and regards the remaining ones as absent, as the contracts README directs.